**First agent project here, so bear with me! My app runs a tool for Claude, returns the result, and repeats. If Claude is also thinking, is there anything extra that I need to pass along?**

Yes, the thinking blocks. On the Claude API, thinking (Claude's reasoning before it answers) works together with tool use. The repeating cycle that you describe is called a tool loop, and in that loop your application sends the thinking blocks, the parts of a response that hold Claude's reasoning, back to the API.

Keep an eye on `max_tokens` while you build this. It is a hard limit on thinking and text combined, every request in the tool loop has its own, and a value that is too low cuts off the answer.